Sending a present once and arranging a surprise that repeats are both options in one Claude marketplace plugin for choosing gifts from major retailers. On the checkout step, the plugin's listing tells the user, "You review and pay on Supraise." The plugin that works this way is called Gift Finder by Supraise.